**Q: Who at OpusClip actually built the Claude Code sales tools, and did their jobs change?**

The go-to-market (GTM) team built them; they weren't handed down from engineering, according to Anthropic's case study. Franz-Josef Schrepf, Head of Enterprise Revenue and Partnerships, said: "I've never written production code. But after a few weeks with Claude Code, I was building workflows that my team uses daily." Roles shifted too. Blake Umlauf went from BDR (business development representative) to GTM Engineer. Revenue Operations manager Patrick Donnelly automated manual renewal prep and now focuses on customer health scoring and pipeline automation.